A correctly configured encryption key can still leave denial entries in an AWS log. When an organization uses an AWS KMS key as its customer-managed encryption key (CMEK) for Claude Platform or Claude Enterprise, every check of that key in Claude produces access-denied errors in a set of four. Two checks therefore add eight. This is normal behavior, and filtering can hide the entries from view in AWS CloudTrail, the service that records them.